D&B Finance Analytics is described in its Claude marketplace listing as a combination of four elements: D&B business intelligence, financial risk insights, predictive analytics and workflow capabilities. The stated aim of joining them is that organizations "can bring credit and portfolio management processes directly into AI-driven workflows." The listing also notes that the product requires a D&B Finance Analytics license.